Hannah runs long migration tasks in Claude Code cloud sessions and never thinks about conversation length. Her colleague, using Claude Sonnet 4.5 for similar work, hit the context limit partway through a task, and the two of them wanted to know why.

The model makes the difference. Compaction summarizes a conversation to free up context, and on some models a cloud session can reach the context limit before compaction happens. Those models are Claude Haiku 4.5, Claude Sonnet 4.5, Claude Opus 4.5, and earlier models, plus Sonnet 4.6 and Opus 4.6 when they use extended context.

On models outside that list, a cloud session compacts automatically before the conversation fills the auto-compact window. Outside a project's threads, Hannah's colleague can run `/compact` by hand; setting a smaller window with `CLAUDE_CODE_AUTO_COMPACT_WINDOW` also brings compaction earlier.